A row in Ingrid's new tracker is marked blocked: her colleague Lisa has been waiting four days for an approval. Ingrid, a product manager, meets the department head in an hour and needs to know who was asked, when, and what came back.

Since Claude in Claude.ai built the tracker from her connected tools, she can continue the same conversation and ask it to dig into that one blocker. Claude pulls the related conversations together so that the full context is visible:

```
The tracker shows Lisa's been blocked on approval for 4 days. Find every mention of this blocker across Slack, email, and meeting notes. I need to see the complete escalation history and current status.
```

The prompt identifies the blocker, lists the three places to search, and asks for two results: the complete escalation history and where the approval stands now.